# Briefing: what ships with the single-agent-loop skill

The single-agent-loop skill in Anthropic's single-agent-loop-kit repository helps move a router-and-subagents system toward one agent loop. Its folder holds four scripts, all plain Python 3 with no dependencies, and a set of templates. Separately, the skill instructs Claude to work with the team's own evals, runner and idioms and not to bring in a framework.

**Scripts**

```text
scripts/coupling_map.py traces.jsonl
scripts/chain_coverage.py <traces> <flow dir> baseline
scripts/compare.py <flow dir> <before> <after>
scripts/estimate.py <flow dir> <measured variant> --reps N
```

- `coupling_map.py` reports which subagents carry the traffic and which always run together.
- `chain_coverage.py` lists each set of agents that run together in production alongside the eval tasks covering it, and fails when a chain has none.
- `compare.py` lines up two eval runs on task completion, latency, model calls, tokens and cost. It lists tasks whose writes or routes changed and says whether the change holds.
- `estimate.py` predicts the next run's tokens from a measured run. Adding `--actual <variant>` shows the estimate beside what a finished run used.

The flow dir is the folder with one subfolder per variant: `.claude/hillclimb/<name>/`, unless the team stores results elsewhere.

**Templates, in `templates/`**

| Step | Files |
| --- | --- |
| 0, audit | `inventory.tsv`, `PLAN.md` |
| 3, fold | `skill-template.md`, `skill_loader.py`, `tool_spec.md` |
| 4, keep as a tool | `tool_spec.md`, `subagent_response.schema.json` |
| 5, upkeep | `CONTRIBUTING-skills.md` |

**Using the output.** Every verdict Claude gives must cite evidence, either a file and line or a number from the traces, and anything inferred must be marked as inferred. An agent run by another company, or sitting behind another team's endpoint, is flagged and left unedited.